A fitness company runs three Claude API features: a live coaching chat, a background agent that reconciles workout records, and a training-plan writer. The platform engineer plans to apply one identical ceiling to all of them.

The limit should match each feature's problem, and limits can count seconds, calls or tokens.

- The chat has a user waiting, so limit seconds: a task timeout in code, with elapsed time shown to the model.
- The background agent risks looping, so limit calls: a cap on calls per task in code, preceded by a last-call message.
- The plan writer's replies run long, so limit tokens: `max_tokens` as a per-response backstop, and a task budget where a loop is involved.

In each pair the first item is enforced from outside the model and the second is a count the model sees. Each is set above what healthy tasks need.